Lin runs a project-wide consistency check after Claude Code uses its tools. When several tool calls go out in parallel, the check starts after each individual call, repeats the same work, and sometimes looks at a half-finished state.

The better trigger is the `PostToolBatch` hook event. In Claude Code, a hook is a user-defined handler, such as a shell command, that executes automatically at a specific point in the lifecycle. `PostToolBatch` fires after a full batch of parallel tool calls resolves and before the next model call. `PostToolUse`, which Lin had been using, fires after a single tool call succeeds.

Moving the check to `PostToolBatch` means that it starts when the whole group of parallel calls has resolved, at a point where Claude Code has not yet made its next call to the model.